The Web Tracking ID is an identifier that helps Zoom support trace a web session, and the Zoom plugin's SDK logs reference (in Anthropic's knowledge-work-plugins repository) calls it essential for investigating Web SDK issues. It is the value of the `x-zm-trackingid` response header, visible in the Network tab of the browser's DevTools. On Meeting SDK Web it appears on the request starting with `info?meetingNumber...`; on Video SDK Web, on the request starting with `lsdk?topic...`. An example header looks like this:

```
x-zm-trackingid: v=2.0;clid=us04;rid=WEB_abc123xyz...
```